**Q: I assume that with the Attentive plugin I can only copy a ready-made journey template, and I can't change its structure. True?**

No, templates are only one of two starting points. The Claude marketplace listing for Attentive says that its MCP server, which links an Attentive account to Claude and other AI assistants, can build automated journeys either from templates or from supported triggers. The structure is editable as well: you can add and edit steps and branches. The server also handles a journey's status, letting you publish, pause or archive it. The listing says "supported triggers," and it notes that available features depend on your account and enabled capabilities. The server instructs the assistant to request your confirmation before changing live programs.